**Nobody on our team ever picked a default for our marketplace. What do its plugins get? And why is that field null on some marketplaces?**

The field is `default_installation_preference` on the Claude Enterprise Plugins API's marketplace object. For an organization marketplace, it is the organization-wide value for every plugin in it that has no setting of its own. If it was never set, it is `not_available`, so that is what those plugins inherit.

The `null` values belong to members' personal marketplaces, where the field is always `null`. To choose a default for an organization-owned marketplace, send `default_installation_preference` to `POST /v1/organizations/plugin_marketplaces/{marketplace_id}`.